Prompt caching prices listed on the Claude Platform reflect a 5-minute TTL (time to live). This condition covers the read and write prices shown for Fable 5.1, Opus 5.5, Sonnet 5.5 and Haiku 5.5, and those prices differ by model. Anthropic also offers extended prompt caching, which is separate from the 5-minute caching that the listed figures describe.